`/feedback [report]` sends product feedback about Claude Code. It opens the same dialog as `/bug` and shares that command's consent step, sending rules, and mid-turn behavior. You confirm on a consent screen before anything is sent. When you're signed in to Anthropic on a first-party connection, the report goes to Anthropic; on a third-party provider, or without Anthropic credentials, Claude Code writes it to a local archive under `~/.claude/feedback-bundles/` that you forward yourself.

```
/feedback
```